A yoga instructor has finished an email about his new class timetable and likes the preview. His question now is how the message gets from the chat to his students' inboxes.

He built it with the Constant Contact app for Claude, where sending goes through a Constant Contact account. When the user is ready to send, they connect or create that account, which lets them import the email and reach their audience. If the instructor already has a Constant Contact account, he connects it. If he has none, he creates one. In the workflow that the app's listing describes, this step comes last, after he has described the email, previewed it and made his edits. He then imports the finished email to reach his students.